**Tool runner iteration, step by step**

A tool runner (beta, in Anthropic's Python, TypeScript, C#, Go, Java, PHP and Ruby SDKs) is an iterable whose items are messages from Claude. For each one, it checks for a tool use request. When it finds one, it executes the tool, sends the result to Claude, and yields Claude's next message. In this Java loop the body only prints, and tools still run:

```java
for (BetaMessage message : runner) {
    IO.println(message);
}
```